Omar, a help desk technician at a university foundation, pushed Claude for Intune to a fundraiser's company iPhone. The icon appeared on the home screen, and he wondered whether he could close the ticket. Claude for Intune is the managed version of Claude for iOS for organizations on the Enterprise plan that use Microsoft Intune.

Installation alone doesn't finish the job. The app becomes "managed" only after the user signs in with organization credentials following the install, and this may require a restart. Omar asks the fundraiser to open Claude for Intune and sign in with her work account through "Continue with Microsoft," since Microsoft is the app's only sign-in method. An Intune app-protection policy that includes Claude for Intune must already be assigned to her, because an employee without one is signed out right away.